A corporate development director, new to her firm's AI setup, wonders whether she must learn a special command to get a recap of recent raises among climate companies. She does not. The funding-digest skill in the S&P Global plugin (in Anthropic's anthropics/financial-services repository) triggers on ordinary requests for a deal flow summary, weekly recap, funding digest, transaction roundup or capital markets briefing.

Its listed trigger phrases include "deal flow digest", "weekly funding recap", "deal roundup", "what happened in [sector] this week" and "capital markets update". It also covers any periodic briefing request about deals, raises or rounds. Filling in the pattern, she could type "what happened in climate this week", and the skill would compile recent funding activity into a one-slide PowerPoint built from S&P Global Capital IQ data.